Grace, a graduate researcher, has three Python functions for checking Claude's outputs: `validate_json`, `validate_python`, and `validate_regex`. Each returns 10 when the text parses and 0 when it fails. Her dataset mixes all three kinds of task, and she has been running it in three manually sorted batches.

Code-based grading, the syntax-checking part of a prompt evaluation, routes each output with one small function that reads the test case's `format` field:

```python
def grade_syntax(output, test_case):
    if test_case["format"] == "json":
        return validate_json(output)
    if test_case["format"] == "python":
        return validate_python(output)
    return validate_regex(output)
```

A value of "json" selects the JSON validator and "python" selects the Python validator. Anything else falls through to `validate_regex`, which serves the "regex" cases. Grace can now run the whole dataset in one pass, provided that each test case has `format` set to one of those three values.